Sending Messages API requests to Claude on a stack that AWS operates means calling the path `/anthropic/v1/messages` on Amazon Bedrock. SDK code does this through `AnthropicBedrockMantle`, presenting an Amazon Bedrock API key or an AWS IAM (SigV4) signature. Betas are requested with the `anthropic-beta` header, limited to those that Bedrock supports. The base URL, `bedrock-mantle.{region}.api.aws`, carries the name of the offering: `bedrock-mantle`.